# Visibility and sequencing in Claude Code monorepo work

Two separate things shape how well Claude Code handles a monorepo, a single repository that holds many packages. The first is configuration. Per-directory CLAUDE.md files load only the conventions for the code being touched, `Read` deny rules in `permissions.deny` block Claude from opening build output and generated code, and `worktree.sparsePaths` checks out only the directories a task needs when Claude creates a worktree. All of these settings control what Claude sees.

The second is how the task itself is scoped and sequenced. This matters when one change reaches into several packages, because the outcome then depends on how the work is handed over as well as on what is visible. The typical case is a shared type: the definition changes in one package, and every call site that uses it has to change with it.

Two techniques help keep such a change consistent.

**One session for the whole change.** Claude receives the shared edit and its call sites together. The decisions behind each edit then stay consistent from the first package to the last. When the work is split by package, Claude has to re-derive those decisions each time.

**A plan before any edit.** The work begins in plan mode, where Claude plans first and writes the plan to a file. Editing starts after the plan exists.

Consider a repository with `packages/shared`, `packages/api` and `packages/web`, where a type in `packages/shared` is used by the other two. Three sessions, one per package, would each work out the decisions again. A single session that starts in plan mode and covers the definition plus both sets of call sites applies the same decisions throughout.